Proof of identity for an AWS service that calls Claude takes the form of an OIDC identity token carrying AWS's signature, which the service trades for Claude API access. A Lambda function, EC2 instance, ECS task, or EKS pod can fetch such a token from the AWS STS `GetWebIdentityToken` API, and this route is the recommended one. EKS alone has a second choice, Kubernetes projected tokens. The exchange mechanism behind both routes is called Workload Identity Federation (WIF).